A sales team's existing CRM (the customer relationship management system), email, calendar and chat tools can feed Claude's work on call prep, summaries and follow-ups, account research, deal and pipeline reviews, and forecast writing. Files that a user uploads are an alternative input for the same jobs. The Claude marketplace offers these capabilities in a plugin named Sales.